`anthropic.APIConnectionError` and `anthropic.APIStatusError` divide Claude API failures in the latest Python SDK by whether a response exists. The first is raised when there is none, as with a network failure or a timeout. The second works as the last branch, taking any error response that earlier branches left. One caution applies to streams: if the connection drops partway, no error event (an error message sent inside the stream) arrives, and `APIConnectionError` might not catch the failure.

```python
client = anthropic.Anthropic()

try:
    client.messages.create(
        model="claude-opus-5-6",
        max_tokens=1024,
        messages=[{"role": "user", "content": "Hello, Claude"}],
    )
except anthropic.APIConnectionError:
    print("Connection failed")
except anthropic.APIStatusError as e:
    print(e.status_code)
```